A Claude Team plan on a monthly subscription can be switched to annual billing. The change is made by an Owner or Primary Owner of the Team plan, who starts it from the Billing settings or from the /upgrade page. Either route leads to a confirmation screen that shows the total cost of the upgrade, and the annual plan begins once the Owner or Primary Owner confirms the subscription.